**While reading through the deployment run types in the Claude API beta, I came across `BetaManagedAgentsTriggerContext`. What is it for, and is it a single fixed shape?**

It describes what triggered a deployment run, and it carries metadata specific to that trigger. It is not one fixed shape. The type is a union, meaning that a value takes one of two alternative forms:

```
BetaManagedAgentsTriggerContext = BetaManagedAgentsScheduleTriggerContext or BetaManagedAgentsManualTriggerContext
```

The first member is `BetaManagedAgentsScheduleTriggerContext` and the second is `BetaManagedAgentsManualTriggerContext`. The Claude API beta's Deployment Runs reference also defines a related type, `BetaManagedAgentsTriggerType`, which states what triggered a run as either `"schedule"` or `"manual"`.